# Worked Example: Matching a Scheduling App to Zoom Calendar Scopes

Suppose a developer is building a scheduling tool that checks availability across several calendars, lists the events on one of them, and then adds or moves an event. The developer consults the classic OAuth scopes reference in the Zoom plugin of Anthropic's knowledge-work-plugins repository, which lists each scope (a named permission) with its associated APIs.

The Calendar category offers `calendar:read` and `calendar:read:admin` ("View calendar") along with `calendar:write` and `calendar:write:admin` ("Manage calendar"). Each `:admin` variant lists the same APIs as its non-admin counterpart.

**Checking availability and listing events.** "Query freebusy information for a set of calendars" and "List events on the specified calendar" are among the 12 APIs of the read scopes. The others get a calendar, an event or the color definitions, list instances of a recurring event, and get or list calendarList entries, ACL (access control list) rules and the authenticated user's calendar settings.

**Adding and moving events.** The write scopes list 16 APIs. Six act on events: insert, quick add, import, update, move and delete. The remainder create a secondary calendar, update a calendar, delete a calendar owned by a user, insert, update and delete calendarList entries, create, update and delete ACL rules, and patch the authenticated user's calendar settings.

**Result.** The write scopes list no get, list or freebusy query APIs, since those appear only under the read scopes. The tool's calls therefore span one read scope and one write scope. The Account category differs, because `account:write:admin` lists "Get account settings" and "Get locked settings" beside its update APIs.